Lucía is writing a chat front end for a tutoring service built on Claude Managed Agents. Her students need to type messages and sometimes interrupt the agent, and she is unsure which type describes what her app may send into a session.

That type, in the beta Managed Agents API, is `BetaManagedAgentsEventParams`: the union type for event parameters that can be sent to a session. It has seven members. Three of them are:

```
BetaManagedAgentsUserMessageEventParams
BetaManagedAgentsUserInterruptEventParams
BetaManagedAgentsUserToolConfirmationEventParams
```

The remaining four bring the union to seven. Lucía uses the user message member for what students type and the user interrupt member for her interrupt button, with the tool confirmation member available as well. The beta API's Send Events endpoint is `POST /v1/sessions/{session_id}/events`.